# Why an instance role alone doesn't sign in the Claude Code engine

A host whose only AWS access is an instance role is not ready for Claude Desktop SSH remote sessions on Amazon Bedrock that use the host's profile (version 7.37095.0 or later, Linux or macOS). The Claude Code engine signs in through one route only, and that route must state where its credentials come from. It is the named profile, written to `config`, `credentials`, or both files on the host, in `~/.aws` or the folder given by `inferenceBedrockAwsDir`.